# `close` and `none` compared in the matter-workspace skill

Two subcommands of the matter-workspace skill in the AI Governance plugin (`ai-governance-legal`, part of Anthropic's claude-for-legal repository) can leave a practitioner with no active matter. A matter is one client's or engagement's folder, `matters/<slug>/`, and the `Active matter:` line in the practice-level CLAUDE.md names the current one.

| | `close <slug>` | `none` |
|---|---|---|
| Purpose | Archive a matter | Detach from any active matter |
| First check | Confirm that `matters/<slug>/` exists | None listed |
| History | Append a "Closed" entry with today's date to `matters/<slug>/history.md` | No entry listed |
| Folder | Move to `matters/_archived/<slug>/` | No move listed |
| `Active matter:` line | Reset only if the closed matter was the active one | Always reset |

Whenever either subcommand resets the line, the value is the same:

```
Active matter: none — practice-level context only
```

For `none`, the skill also tells Claude to confirm the change with the user.

Neither subcommand handles retention. Closing archives a matter and does not delete it, and the skill places retention policy out of scope. Conflicts checks are excluded as well: they belong to the practitioner or firm, and the intake for a new matter captures only what the user declares.

The `Active matter:` line has a narrow role in where work is saved. The matter-workspace skill tells a substantive skill, one that does the legal work, which folder is active, but it does not auto-route outputs; the substantive skill chooses where to write. In the same way, it makes no judgment about whether reading across matters is appropriate. It reads the `Cross-matter context:` flag and obeys it.